**One reply mode edit, two names in the event**

A script that counts changed Claude Tag settings by counting entries in `updated_fields` overcounts reply mode edits. Any change to `reply_mode` on a Slack channel or workspace records a `ccr_agent_updated` event in the Activity Feed with two names for that one setting. They are `self_sleep` and `wake_level`, and they come together on every change. Claude Tag's API is restricted to Claude Enterprise organizations and is in beta.